**Fuel iX at TELUS: how the platform developed**

Fuel iX is the proprietary generative AI (GenAI) platform of TELUS, a Canadian communications technology company. The stages below are drawn from Anthropic's customer story about TELUS.

1. **A decision to build.** When GenAI first came to market, TELUS built Fuel iX rather than simply adopting publicly available AI tools. The design philosophy was "choice-first": a secure, flexible environment where team members choose among AI models for different tasks, with Anthropic's Claude models among the options.

2. **A preference emerges.** Justin Watts, Distinguished Engineer at TELUS, said: "When TELUS gave our team access to multiple AI models through Fuel iX, Claude became the overwhelming choice." He put the platform's volume at 100 billion tokens monthly and said Claude was the preferred model for some of the company's most complex and creative tasks.

3. **Opening to customers.** Internal success led TELUS to make Fuel iX available to its customers too. Businesses of all sizes can reach models like Claude through it, as part of TELUS's effort to drive AI adoption across Canada. The story also reports that TELUS's GenAI Customer Support tool, which Fuel iX powers, became the world's first to achieve ISO 31700-1 Privacy by Design certification.

4. **Wider operational use.** At the time of the story, TELUS was extending Claude's integration into operational areas such as finance, planning and program management, and it was deliberately choosing partners aligned with its ethical standards. "We're rooting for Anthropic because we believe responsible AI development must win out in the market," Watts said.